**A Tunnels API key ended up in a build log. We revoked all active keys in Claude Enterprise. Only the key leaked, so our research preview MCP tunnels' tokens should be fine, correct?**

Don't assume so. For the response that covers tunnel pages showing a **Beta token** or "Use connect tokens for this tunnel", a possibly exposed key brings more work after the revocation:

1. Handle the Beta token of each tunnel as if it leaked. An Owner rotates it, which disconnects the tunnel clients using it, and contacts your Anthropic account team.
2. Apply the beta tunnel steps to any tunnel marked "This is a beta tunnel". Those steps remove the custom connectors pointing at the tunnel domain, archive the tunnel permanently, and notify Anthropic.
3. After that, check each tunnel.